Custom subagents in Claude Code are reusable specialists that you define. A subagent is a delegated worker inside one session that handles a side task in its own context and returns a summary. Making a custom one lets you set up that specialist for repeated use and control which tools it is able to use.